**Auto-Archive and Scheduled listener patterns**

Auto-Archive and Scheduled are two of the common patterns given by the listener-creator skill in the email-agent demo of Anthropic's claude-agent-sdk-demos repository. A listener is a TypeScript file that runs custom logic when an event occurs. Auto-Archive applies a basic filter, archives the email, marks it as read, and can optionally notify the user. Scheduled runs at a specific time, queries emails, analyzes them, and sends a summary.